**Design note: why /my-voice is personal and keeps changing**

The "Write in my voice" workflow in Claude Cowork produces /my-voice, a custom skill that describes one person's writing. Several of its design choices follow from treating a voice as individual and unfinished.

*Input stays flexible.* The workflow operates almost wholly through connectors, which link Claude to a person's tools, so no working folder is required. Someone who prefers not to connect mail has an alternative: export sent emails and documents they are proud of into a folder and direct Claude there.

*Memory sits underneath.* The optional Productivity plugin includes /memory-management, a memory system with two tiers in which Claude stores what it learns about how the person works. The person's own /my-voice is layered on that.

*The first result is provisional.* An initial profile captures a single moment, while the writer's voice continues to move. The workflow therefore depends on a feedback loop. After editing a draft that Claude wrote, the person either tells Claude to add the rule to /my-voice or says "remember that," and Claude records it in the skill's memory. Repeated over a few weeks, this narrows the gap until drafts need very little editing.

*Sharing has two forms.* The skill belongs to one writer, so the thing that usually spreads through a team is the method: each teammate builds a profile of their own by the same steps. Sharing the skill itself suits an EA or comms partner who drafts on the owner's behalf.